# How to let Claude configure a Claude Code cloud environment

Every Claude Code cloud session runs in a cloud environment, which holds the session's network access, environment variables, network secrets, and setup script. Claude can draft these settings for you.

**1. Start the request.** For a new environment, open the **New environment** dialog, select the **Set up with Claude** button, and send the message that is already filled in. For a personal environment that exists already, ask Claude inside a cloud session that uses it:

```text
The build can't reach our package registry. Update this environment so it can.
```

**2. Read the card.** Claude presents its proposal on a card, and accepting the card is what saves the settings to the environment. Go through them before you accept. Give any setup script a careful reading, because that script runs as root. If the card holds a key, token, or password that you don't want Claude's commands to read, decline it.

**3. Supply keys through the form.** Claude may ask you for an API key. Enter it at claude.ai/code in the form that Claude shows, and don't paste it into a message. The form saves the key as a network secret.

A network secret is an API key or token stored on the environment so that Claude can call the API. The key lives outside the session's VM. Anthropic's agent proxy adds it to requests for the hosts listed on the secret, after each request has left the VM. Sessions can still use the key, and they can read it if the API repeats it in a response, so save a narrowly scoped key.